**The same tag, a different image**

On an earlier project, release manager Viktor saw someone push a new build over an existing version tag, and the deployed container changed without anyone noticing. He now keeps a spreadsheet of what each tag should contain and does not want to repeat that for Claude apps gateway, the private HTTPS endpoint his Claude Code users sign in to.

Anthropic's AWS example creates the Amazon ECR repository with immutable tags:

```bash
aws ecr create-repository --repository-name claude-gateway \
  --image-tag-mutability IMMUTABLE \
  --image-scanning-configuration scanOnPush=true
```

With `IMMUTABLE` set, the `<version>` tag pinned at deploy time, as in `claude-gateway:<version>`, cannot later be silently re-pointed at a different image. The same command turns on scanning at push through `scanOnPush=true`. Viktor adapts it to his own account, bearing in mind that the example targets customer-managed infrastructure and is not a supported production deployment.